Question, call, result: that is the order in which Claude reads the conversation after it has called one tool. The roles run `user`, `assistant`, `user`. The question stays as first asked, the call is the `content` of the first response placed under the `assistant` role, and the result is a `tool_result` block (the tool's output) under the `user` role. These three items form the `messages` array of the follow-up request to the Claude Messages API.